A first job, a side gig and a full-time hourly role are the three goals named on one Claude marketplace listing to describe who its plugin serves. The listing belongs to Snagajob, a plugin for searching hourly and part-time jobs from a Claude conversation. In the listing's own words, Snagajob "connects you to opportunities fast" whichever of the three a person is after.